**Which Claude Code requests carry a Bedrock service tier**

Three kinds of Claude Code traffic are unaffected by a service tier setting on Amazon Bedrock: model access checks, requests to Mantle (the Bedrock endpoint with the native Anthropic API shape), and requests that pass through a Claude apps gateway. All other Invoke API requests include the tier, provided the session has `ANTHROPIC_BEDROCK_SERVICE_TIER` set to `default`, `flex`, or `priority`. Claude Code transmits that value in the `X-Amzn-Bedrock-Service-Tier` header.